# OAuth Settings in the MCP Inspector web client

Each server in the MCP Inspector web client has its own OAuth Settings, found inside Server Settings. They describe how the Inspector obtains authorization for that server.

The first group identifies the client and what it asks for. You enter a client ID and secret, and list **Scopes** separated by spaces. The **Redirect URI** field is read-only and exists to be copied into a pre-registered client; its value follows the origin at which you opened the Inspector and the callback path.

A second group governs tokens: **Request refresh token**, **Send scope on token refresh**, **Use DPoP (sender-constrained tokens)** and **Revoke tokens on clear**. You can also supply additional authorization parameters and override the authorization and token URLs.

Two options deal with special cases. **Skip issuer metadata validation** is meant only for a trusted authorization server that is known to publish a non-matching issuer, with Microsoft Entra ID's multi-tenant endpoints as an example. **Insufficient-scope response** determines what follows a `403 insufficient_scope` reply: the Inspector either triggers step-up authorization or surfaces the error.

Finally, **Enterprise-managed authorization** replaces the interactive login. The connection is routed through the enterprise identity provider (IdP) configured in Client Settings, the install-level configuration shared by every server. Choosing it adds two fields, a **Resource AS Client Private Key** and a **Resource AS Expected Issuer** to pin, where AS stands for authorization server.